**Q: I avoid touching `/effort` mid-session in Claude Code on Bedrock because I don't want to lose the prompt cache. Do I still need to?**

With newer models, no. Claude Code 2.1.347 (December 14, 2026) improved `/effort` and `ultrathink` on Bedrock, Google Cloud and the Claude apps gateway. On those platforms, with newer models, two things hold:

- Changing effort keeps the prompt cache.
- `ultrathink` runs its turn at the xhigh effort level.

Both improvements were stated for newer models only, so don't assume that an older model keeps its cache across an effort change. You also need 2.1.347 or later, which `claude --version` will confirm.